**Other teams are starting to build on my Claude Code plugin. Do I need to do anything special when I cut a release?**

Tag each release in git using the `<plugin>--v<version>` naming convention, with your plugin's name first, then `--v`, then the version. For a plugin called `code-formatter`, every release tag would begin with `code-formatter--v`.

The tags matter to the teams downstream of you. A plugin entry in a marketplace's `marketplace.json` catalog can declare a dependency on your plugin with a version range, and Claude Code resolves such ranges against tags in this format. Tagging your releases this way is what lets plugins that depend on yours resolve a version.